An archivist digitizing old photographs wants an example of Claude working with images and doesn't know which folder to open. Claude Cookbooks (anthropics/claude-cookbooks) sorts its material by topic, and its CLAUDE.md maps the directories:

```
capabilities/      # Core Claude capabilities (RAG, classification, etc.)
evals/             # Model evaluation patterns and benchmarks
skills/            # Advanced skill-based notebooks
tool_use/          # Tool use and integration patterns
multimodal/        # Vision and image processing
misc/              # Batch processing, caching, utilities
third_party/       # Pinecone, Voyage, LlamaIndex integrations
extended_thinking/ # Extended reasoning patterns
scripts/           # Validation scripts
.claude/           # Claude Code commands and skills
```

Vision and image processing sit in `multimodal/`, so he starts there. To sort the photographs into categories he would look at classification in `capabilities/`, and for batch processing or caching he would open `misc/`. Integrations with Pinecone, Voyage and LlamaIndex are in `third_party/`. Two similar names hold different things: `skills/` has advanced skill-based notebooks, while `.claude/` has Claude Code commands and skills.